A WooCommerce seller who asks Claude about coupons, stock, products, revenue or orders, or who wants to change an order status or update a product, is served in the Windsor.ai for E-commerce plugin by the `woocommerce` skill. Questions from a Shopify seller about refunds, variants, customers, discounts, inventory, products, average order value, revenue, sales or orders go to the `shopify` skill, which both analyzes and updates that store.